**Q: I'm looking up a Managed Agents agent on Amazon Bedrock with Terraform. What does the default config of the `agent_toolset_20260401` toolset give me?**

It gives you two attributes. In the Anthropic Terraform provider, the `anthropic_beta_bedrock_agent` data source represents a Managed Agents agent on Amazon Bedrock, and its nested schema `tools.agent_toolset_20260401.default_config` contains:

- `enabled`, a Boolean
- `permission_policy`, a nested attribute that holds the permission policy for tool execution

Both are read-only, so you can read them from the data source but cannot set them there. They sit under the top-level `tools` list, which reports the tool configurations available to the agent with every default filled in. The provider is in public beta, and breaking changes may require updates to your configuration.